For reading metrics from Baremetrics SaaS analytics, Claude has four tools available: `get_metric`, `get_metrics_summary`, `get_metric_plans`, and `get_metric_customers`. A fifth tool, `get_cohorts`, covers cohorts. These five come from the Baremetrics plugin, which is listed in the Claude marketplace and gives Claude access to that analytics data on a read-only basis.